**An unchanged system prompt and an SDK-held history**

A team that leaves history management to an Anthropic product can skip the search for rewritten turns. If the product is the Claude Agent SDK, the team should first confirm that it passes the same system prompt throughout, because the exemption depends on that. With Claude Managed Agents, claude.ai or Claude Code managing the history, there is nothing to change. The skipped work is the preserved-thinking migration, which keeps earlier `thinking` blocks valid on models such as Claude Opus 5.5.